Above 5,000 sessions, Delete project may decline to act. The Compliance API endpoint can refuse a project in claude.ai's new projects experience that has more than 5,000 sessions, answering 409 Conflict and deleting nothing. It is the same response that a blocking session produces, such as the session of a thread connected to the owner's computer. The refusal is possible at that size, not certain. Access is limited to Claude Enterprise organizations.